Each time a new model is announced, Ingrid, who leads a structural biology group, reads the published scores and still cannot say whether her team should change anything. She usually tries a few random questions and goes by feel.

According to the Claude Academy course AI Fluency for Scientists (beta), new models come out often and their public scores say little about your own work. The course's last part, "Set benchmarks for the progress that matters to you", replaces guesswork with a personal benchmark: a repeatable way to measure whether AI is getting better at the tasks you care about. With her own five-task benchmark, Ingrid can tell in minutes whether a new model is better at her work. The course also has her decide in advance what she will do when a model does turn out to be better.